# Timeline of a Fork Pull Request to anthropics/claude-code-action

This timeline follows a change to Claude Code Action, the Claude Code action for GitHub pull requests and issues, from an outside contributor who works in a fork and has no write access. The steps come from the project's contributing guide.

**Branch.** The contributor creates a new branch from `main`, for example with `git checkout -b feature/your-feature-name`, makes the changes and commits them.

**Local checks.** Before pushing, the contributor runs `bun test`, `bun run typecheck` and `bun run format:check`.

**Push and open.** The branch is pushed and a pull request is created. The contributor's remaining duties are to ensure that all CI checks pass and to request review from maintainers.

**Waiting.** On a pull request from a fork, checks usually begin only once a maintainer has approved them.

**Approval.** A maintainer reviews the changes, including any to workflow files and test scripts, and then selects **Approve and run**. That starts every waiting workflow. If the contributor pushes new commits, a new approval can be needed.

**Results.** Jobs that call Claude, such as `claude-review.yml` and those in `test-*.yml`, show as skipped. A skipped job has not thereby passed.

**Merge.** The `test-*.yml` jobs run on `main` after the merge.

**Release.** If the pull request carries the `breaking-change` label, it appears in a separate section of the release notes, and the release title says `(breaking changes)`. Only the pull request's title is shown in the notes, so that title should say what changes.